**CLI flags without a Claude Desktop equivalent**

`--print` and `--output-format` are Claude Code CLI flags that aren't available in the Code tab of Claude Desktop, because Desktop is interactive only. `--allowedTools` and `--disallowedTools` are a partial case: Desktop has no per-session equivalent for them, but permission rules written in settings files still apply to Desktop sessions.